The pull request for a theater's ticket-booking assistant needs a description that reviewers can check: what was wrong, what changed, and what improved. The work concerns preserved thinking on the Claude Messages API, where editing the `system` prompt, `tools`, or earlier messages invalidates a later `thinking` block. If the developer makes the fixes with `/claude-api preserved-thinking-migration` in Claude Code, that summary is produced as the fifth and last step.

The Report step lists each cause, the change made for it, and the counts before and after. When the project has an eval, the `claude-api` skill adds a comparison of scores and token usage with and without dropped `thinking` blocks. The skill's test requests and replays are real requests billed at the model's normal rates, sent only after it states the cost and receives approval.